"Govern, manage, and observe your entire Agent ecosystem" is the tagline of a Claude marketplace plugin concerned with oversight of an organization's agents and of the APIs, MCP (Model Context Protocol) servers and large language models around them. That plugin is MuleSoft. A user browsing the Claude marketplace finds it under the MuleSoft name, with a button labeled "Add to Claude" for adding it.